For a film-location scouting app, a lead agent delegates permits research to one agent and weather research to another. The developer sees the request go out and the weather summary come back, but she wants to watch the weather agent's own work in between.

This is a multiagent Claude Managed Agents session, meaning the agent that the session runs delegates to other agents and the session has several threads. The terminal view of `ant beta:sessions connect` follows the primary thread. That thread includes the messages exchanged between the session's agent and the agents it delegates to, which is why she sees the handoff and the reply.

The browser viewer follows every thread, so she adds `--web`:

```bash
ant beta:sessions connect sesn_011CZkZAtmR3yMPDzynEDxu7 --web
```

This opens the Claude Console's session viewer in her browser. The command needs `ant` CLI version 1.32.0 or later.